A product owner can reach the point where a requirements and design spec arrives as a pull request and reviewing it is their first task on the spec. Behind that is a non-interactive job that starts when an accepted intent.md, the file stating the request, is merged in the intent home. The job has Claude run the spec pass with the organization's skills loaded and commits spec.md. Teams build up to it by running the prompt manually, then turning it into an organization-level slash command. This progression belongs to the requirements and design play in Claude Academy's AI-native SDLC playbook.